A data-cleaning service launches an agent on each uploaded spreadsheet and nobody watches it work. Its developers never added a cost ceiling, because a stuck agent always gave up eventually. That assumption needs review before the move from self-hosted Claude Managed Agents 0.18.0 to 0.20.0.

The stopping point they relied on was a limit of 500 model replies in a turn. In 0.20.0, a turn that calls sandbox tools or custom tools no longer stopped there, so such a turn can run without a limit and keep spending.

The control to use is a session budget, and every unattended session should have one. The budget's amount is expressed in cents, so "500" means $5. The service should attach a budget wherever its code creates these background sessions.